Sofia, a mobile developer at an agency, tried to silence every automatic handler in Claude Code by editing her own settings. The repository's handlers stopped, but the agency's check still runs, and so does one from the plugin everybody is given.

She had put this in `.claude/settings.local.json`:

```json
{
  "disableAllHooks": true
}
```

The result is what Claude Code is designed to do. When `disableAllHooks` is `true` in any settings file other than managed settings, project and local hooks stop, and in most cases user and plugin hooks stop as well. Three groups keep running: managed hooks deployed by the organization, Agent SDK hooks, and hooks from plugins force-enabled in managed `enabledPlugins`.

The two survivors on Sofia's machine are a managed hook and a force-enabled plugin's hook. Stopping every configured hook takes the same key in managed settings.